**Code review: scoring reranked results against golden chunks**

This review walks through part of the Python reranking evaluation in the Claude Cookbook guide "Enhancing RAG with contextual retrieval" (September 13, 2024). A golden chunk is the known correct chunk for a test query, and `golden_contents` holds their stripped text. `semantic_results` holds candidates from the contextual vector database, and `rerank_response` is what Cohere's `co.rerank` returned.

```python
documents = [
    f"{res['metadata']['original_content']}\n\nContext: {res['metadata']['contextualized_content']}"
    for res in semantic_results
]
# ... co.rerank call produces rerank_response ...

retrieved_docs = []
for r in rerank_response.results:
    original_result = semantic_results[r.index]
    retrieved_docs.append(
        {"chunk": original_result["metadata"], "score": r.relevance_score}
    )

chunks_found = 0
for golden_content in golden_contents:
    for doc in retrieved_docs[:k]:
        retrieved_content = doc["chunk"]["original_content"].strip()
        if retrieved_content == golden_content:
            chunks_found += 1
            break

query_score = chunks_found / len(golden_contents)
total_score += query_score
```

**Why does the reranker get a combined string?** Each entry in `documents` joins the raw chunk with the context generated for it, which gives `rerank-english-v3.0` both kinds of information when it judges relevance.

**Why go back to `semantic_results`?** The combined string has the context appended, so it would not equal a golden chunk's text. Looking up `semantic_results[r.index]` recovers the chunk's metadata, including `original_content`, while `r.relevance_score` is stored beside it. `documents` is built in the same order as `semantic_results`, so the index is valid for both lists.

**What counts as a hit?** Only exact equality after `.strip()` counts, and only within the top k. The `break` stops a golden chunk from being counted twice.

**How is the final number formed?** A query earns the fraction of its golden chunks that were found. After the loop over queries, `average_score = total_score / total_queries` and `pass_at_n = average_score * 100` give Pass@k.